An archivist's developer plans to assign one agent to each of 1,400 scanned-letter transcripts. On his laptop, a trial with 60 transcripts never seemed to have more than a handful in progress at once.

Two limits of Claude Code dynamic workflows, in which a Claude-written JavaScript script spawns subagents, shape this job. A workflow runs up to 16 agents concurrently, and fewer on machines with limited CPU cores. Work planned beyond the concurrency limit queues until a slot frees up, so the 60-item trial was proceeding normally. A single run is also capped at 1,000 agents, which means that one agent per transcript does not fit all 1,400 into one run. He can divide the collection between two runs or ask for several transcripts per agent.

Launching workflows from the Python Agent SDK requires Claude Code v2.1.154 or later, and `claude-agent-sdk` 0.2.90 and later bundle a compatible CLI.